The Governance team and escalation section of the practice profile template in Anthropic's `ai-governance-legal` plugin records the team, the vendor relationship owner and the AI risk owner, who may be the CISO, CPO, GC or a dedicated role. It also contains an escalation matrix stating who handles an issue, who it escalates to and when. The matrix covers six issues: new use cases at the standard, elevated and high tiers, vendor AI incidents, regulator inquiries and employee AI misuse.